Marta runs the front desk at a climbing gym, and her nephew has offered to write something that lets Claude check which classes still have space. He keeps calling it a "server". She expects something she can switch on in Claude, and she wonders whether they are talking about two different projects.

They mean the same thing. What he would build is an MCP server, a program that gives Claude tools it can call. A tool is a function that the server offers, such as one that looks up open places in a class. People who use Claude, like Marta, see that program as a connector. "MCP server" is the developer's name for the program, and "connector" is how it appears to the person using Claude.